**`orders` and `shipping`: merge first or fold together**

`orders` and `shipping` are two subagents in the support-desk example of the single-agent-loop-kit, and the first item on the as-tool plan's worklist merges them into one. The plan described both as thin, with 60 and 80 tokens of prompt and read-only tools. It therefore called folding the pair in a single change, without merging first, "a fair alternative." Doing so saves one eval run, at the cost of the safety of a step in which the main agent does not change.